**Code review: the Compose file for a local MCP tunnel**

A teammate submitted this `docker-compose.yaml` for local testing of MCP tunnels on Claude Platform, the research preview feature that links Claude to a private MCP server.

```yaml
services:
  mcp-proxy:
    image: us-docker.pkg.dev/anthropic-public-registry/images/mcp-proxy@sha256:d243d30642d39857a0579e465cb3b9bf3ae7c1141e83143bb6856777a31467a5
    volumes:
      - ./config/mcp-proxy.yaml:/etc/mcp-gateway/config.yaml:ro
      - ./data:/data:ro
    restart: unless-stopped

  cloudflared:
    image: cloudflare/cloudflared@sha256:0e56c13c7058fcef9c4f0e7d83372f82330548dbf8f8b366f3d8b506526d93b2
    command: tunnel --no-autoupdate run --url http://localhost:8080
    environment:
      - TUNNEL_TOKEN
    network_mode: "service:mcp-proxy"
    restart: unless-stopped

  hello-mcp:
    image: python:3.13-slim
    working_dir: /app
    volumes:
      - ./hello_server.py:/app/hello_server.py:ro
    command: sh -c "pip install --quiet mcp && python hello_server.py"
    restart: unless-stopped
```

**Structure.** The first two services form the tunnel stack. The third is the sample MCP server, which Claude reaches at `https://echo.<your-tunnel-domain>/mcp`.

**Proxy.** The image comes from Anthropic's public registry path and is pinned by digest. Both mounts end in `:ro`. The host file `config/mcp-proxy.yaml` appears inside the container as `/etc/mcp-gateway/config.yaml`, and `./data` appears as `/data`. The differing file names are correct.

**cloudflared.** Its image is digest-pinned as well. `TUNNEL_TOKEN` is listed with no value, so it is taken from the environment. The `localhost:8080` target goes together with `network_mode: "service:mcp-proxy"`, which has this container share the proxy's network. Keep both lines.

**Sample server.** `hello-mcp` starts from `python:3.13-slim`, mounts its script read-only under `/app`, installs the `mcp` package with pip and runs the script.

**Restart policy.** Every one of the three services sets `restart: unless-stopped`.

The file matches the quickstart layout and is approved for local testing.